**"Your privacy choices" in claude.ai**

"Your privacy choices" is an item in the overflow menu of claude.ai, found by clicking "Settings > Help > Your privacy choices". It gives a claude.ai user control over how and when their personal data is shared or used. Necessary cookies, which Anthropic uses for basic functionality such as authentication, site preferences and security, cannot be refused.